**Q: My repository sets `CLAUDE_CODE_DISABLE_NONESSENTIAL_TRAFFIC`. I take it a cloud session hosted by Anthropic honors that in full?**

It doesn't as of Claude Code 2.1.327. In Anthropic-hosted cloud sessions, a repository's `CLAUDE_CODE_DISABLE_NONESSENTIAL_TRAFFIC` now acts at most as `DISABLE_TELEMETRY`. The effect of `DISABLE_TELEMETRY` is the ceiling on what the repository's value can do there.

This was part of a broader change in the same release: Anthropic-hosted cloud sessions now ignore more of a repository's flag and plugin delivery settings. The change is described for settings that come from the repository and for sessions that Anthropic hosts.